**Longer uploads, lower-case `sni` and a `400` on Bun**

An upload that keeps moving through a TLS-terminated tunnel in Anthropic Sandbox Runtime (srt) is no longer cut 300 s after its start, since the cut now follows 300 to 360 s without movement. Code in `filterRequest` receives the server name, `sni`, in lower case. Bun now matches Node's parser by returning `400` for an HTTP/1.1 request inside a tunnel that lacks a `Host` header. These are among the differences that a user of `tlsTerminate` can observe on a supported runtime, compared with the earlier per-tunnel listener.